Horizon3 NodeZero, according to its Claude marketplace listing, gives users access to two kinds of information: exploitability data and proof-of-exploit context. The stated reason is prioritization, so that users can "prioritize what actually matters." The listing then describes a follow-up step in which users validate their fixes by running verification tests through the plugin.